An orchestra's program-notes assistant sent composer biographies to Claude as a document split into many blocks. To cache the material, the developer had placed cache control on a block in the middle of `document.source.content`. A colleague's version marked the final block instead. After May 1, 2025, only the first version produced a validation error.

That day's Claude API change required cache control to be specified directly in the parent `content` block of `tool_result` and `document.source`. For the nested blocks inside `tool_result.content` or `document.source.content`, the outcome depended on position:

- On the last block, the API detected the cache control and automatically applied it to the parent block, for backward compatibility.
- On any other block, the result was a validation error.

The fix for both versions was the same: remove cache control from the nested biography blocks and set it on the parent block.